Yesterday a developer of a bike-repair troubleshooting bot restarted his self-hosted Claude Managed Agents Compose stack with the release's mock sign-in provider so he could try the console. Today he opens a fresh terminal window and is about to type `docker compose` commands straight away.

One line has to come first. The stack with the mock provider depends on the `COMPOSE_FILE` variable, and the `export` that sets it holds only for the terminal where it ran. In every new terminal he opens for `docker compose`, he repeats it from the `compose` directory:

```bash
export COMPOSE_FILE=docker-compose.yml:docker-compose.oidc.yml
```

The new terminal should not be the one where `ANTHROPIC_BASE_URL` and `ANTHROPIC_API_KEY` are exported for `ant`. The mock provider remains for throwaway data only, since anyone reaching it receives an administrator's token.